The argument to `WithOptions` in the Anthropic C# SDK is a lambda shaped `options => options with { ExtraHeaders = ... }`, where `ExtraHeaders` is the set of additional HTTP request headers. The method returns a copy of the Claude API client, and `Messages.Create` works on that copy in the ordinary way. The client that was copied keeps its settings.

```csharp
var copy = client.WithOptions(options => options with
{
    ExtraHeaders = new Dictionary<string, string> { ["anthropic-workspace-id"] = "wrkspc_other" },
});

var message = await copy.Messages.Create(new MessageCreateParams
{
    Model = "claude-opus-5-6",
    MaxTokens = 1024,
    Messages = [new UserMessageParam { Content = "Hello" }],
});
```